**Q: A work order is a work order, so Claude for Manufacturing uses one field for them whether they come from production or maintenance. True?**

False. The plugin's handoff contracts, the files in `shared/contracts/` that define the data one skill emits and another consumes, keep production work orders and maintenance work orders as separate fields with separate names. The contracts README explains that they are different records, even though the two systems use the same word for them. The requirement appears under the contracts' third rule, on identifiers, which also has each join-key field carry both its normalized key and the source system's verbatim value.